Over a school year, a chemistry teacher has made a dozen artifacts with Claude, including quizzes and a periodic table game. She tracks them in a spreadsheet and wishes they sat together under a name of her choosing.

As a subscriber to the Claude Pro plan, she can create a Claude profile. The steps are to create the profile, choose a username, and add the artifacts she has made to it. Two conditions matter before she tells colleagues to look her up. The Claude profile feature is in beta, and public profiles aren't available in all regions, so whether she can have a public one depends on where she is. The profile is one of Pro's listed benefits, alongside more usage per session than the Free plan and early access to new features.